**What to leave out of a support ticket, and what not to hand a colleague**

A developer who writes to Anthropic for help with the Claude API might be tempted to paste in a credential, and a teammate might ask to borrow it. Both should be avoided. Support tickets, emails and public forum discussions are all unsuitable places for it, including when Anthropic is the recipient. The teammate's correct route is to get a separate key. The item being kept private in both cases is the Claude API key, which deserves the same secrecy as a password.